**MCP tunnel proxy: configuration location**

The MCP tunnel proxy, part of MCP tunnels on Claude Platform (research preview), gets its configuration from a place that depends on the deployment method. Under Compose, it reads the file `/etc/mcp-gateway/config.yaml`. Under Helm, it reads the rendered ConfigMap, which is populated from the `gateway.config.*` values. Fields such as `listen_addr`, `routes` and `log_level` are supplied through whichever of the two applies.